**Briefing for security teams and authorizing officials: Claude for Government Desktop**

*Context.* Anthropic released Claude Code and Claude Cowork in public beta in Claude for Government Desktop on July 7, 2026. This briefing lists the oversight features and security documents that accompanied the launch.

*Audit trail.* Claude for Government records every administrative action in a hash-chained audit log, which Anthropic describes as tamper-evident. Organization administrators can review the log directly in the product.

*Control on the vendor's side.* Sensitive operations on Anthropic's side require two-person approval.

*Answering oversight requests.* Usage exports hold metering data only. The stated purpose is to let agencies answer ATO (authorization to operate) and IG (inspector general) requests without moving sensitive material. Security teams and authorizing officials also get documentation that supports the agency ATO process.

*Public document.* Anthropic said at launch that it was publishing its FedRAMP Secure Configuration Guide as a public-facing document. Customers can use the guide to configure their Claude for Government product in a secure manner.

*Documents under NDA.* Two further items are available under a non-disclosure agreement through Anthropic's trust center:

- the formal change notification, which FedRAMP requires Anthropic to provide and which contains details associated with this change;
- a penetration-test summary for the new desktop client.

*Still to come, as of the launch.* Anthropic said that follow-up penetration-test summaries would be provided once available.